**The stream ends during a long quiet stretch**

A genomics lab's notebook app shows agent progress while analysis jobs run, and some steps produce nothing visible for a quarter of an hour. After the lab upgraded self-hosted Claude Managed Agents from 0.16.0 to 0.20.0, the app began marking such jobs as done too early, because it treats a closed connection as completion.

In releases after 0.16.0, an event stream (the connection that delivers session events) closes once 10 minutes pass with no event. No error reaches the client, and the agent's turn may well be in progress.

The lasting fix lives in the client: reconnect when the stream closes, then list past events to catch up. While the developers build that, the operator can increase `limits.event_stream_idle_timeout` on the server so that quiet streams stay open longer.